**Passing an API key to a stdio MCP server**

A Model Context Protocol (MCP) server started over stdio does not receive every environment variable. It inherits a limited, platform-dependent subset, so a value such as `MYAPP_API_KEY` may be missing. To supply such a variable, or to replace one of the defaults, a Claude Desktop user adds it to the server's entry in `claude_desktop_config.json` under a key named `env`:

```json
{
  "mcpServers": {
    "myserver": {
      "command": "mcp-server-myapp",
      "env": { "MYAPP_API_KEY": "some_key" }
    }
  }
}
```